An account-level token grant under Zoom's Server-to-Server (S2S) OAuth depends on a value taken from the Server-to-Server OAuth app credentials in Zoom Marketplace. That guidance comes from the OAuth environment variables reference shipped with the Zoom plugin for Claude in the `anthropics/knowledge-work-plugins` GitHub repository. The reference lists "S2S OAuth" as the condition under which the value is required, and the `.env` key that holds it is `ZOOM_ACCOUNT_ID`.